**Is `workspace_id` mandatory in a Workload Identity Federation token exchange, or can I get by with fewer IDs?**

That depends on the federation rule. Every exchange for the Claude API carries three IDs: the rule's (`fdrl_...`), the service account's (`svac_...`) and your organization's. The workspace ID (`wrkspc_...`) is added when the rule covers more than one workspace, and in that case the exchange fails without it. The Anthropic Python SDK takes all four as arguments of `WorkloadIdentityCredentials`:

```python
from anthropic import WorkloadIdentityCredentials, IdentityTokenFile

credentials = WorkloadIdentityCredentials(
    identity_token_provider=IdentityTokenFile(
        "/var/run/secrets/anthropic.com/token"
    ),
    federation_rule_id="fdrl_...",
    service_account_id="svac_...",
    organization_id="00000000-0000-0000-0000-000000000000",
    workspace_id="wrkspc_...",
)
```